**My team works out of eSentire Atlas tickets all day, and I just found atlasFindings in the Claude marketplace. Which of its tools deal with tickets?**

Six tools in the atlasFindings plugin have tickets in their names:

```
create_ticket
get_ticket
get_ticket_comments
get_ticket_options
list_tickets
update_ticket
```

Going by those names, `create_ticket` and `update_ticket` are the two that create or change a ticket, while `get_ticket`, `get_ticket_comments`, `get_ticket_options` and `list_tickets` retrieve ticket information. That set lines up with the plugin's marketplace description, which says atlasFindings lets users "act on tickets" across their eSentire Atlas environment.